`allowedPluginMarketplaces` lets an administrator of Claude Desktop on 3P deliver a plugin's hook to every user. Put the hook in the plugin's `hooks/` folder or manifest, then add the plugin's marketplace to `allowedPluginMarketplaces` with `installationPreference` set to `"required"`. Once Claude Desktop has fetched the marketplace, the hooks run in each session, from its first message at the latest. A user can still turn them off in a local Code session by using `disableAllHooks` in their own or a project's Claude Code settings.